A developer tuning a Claude-based support chatbot already has an eval harness that writes results into its own folder layout. She wants a readable HTML report comparing prompt versions, and she is about to write page templates that parse those folders directly.

The hillclimb eval report tooling splits that job in two. An adapter reads whatever the run directory looks like, and a renderer produces `report.html`. The single handoff between them is `state.json`, a JSON file in the hillclimb state schema (v2). Since everything passes through that one file, her folder layout is a matter for the adapter alone. Her task is to have an adapter turn the run directory into a `state.json` holding at least `metrics`, `variants` and `examples`, and the renderer builds the report from that.